A ticket at a pet-supply retailer reads "let claude.ai reach the warehouse server," and the engineer intends to close it as soon as the pods are running. The company has its own rules for cluster workloads, and nobody has compared the install against them.

The steps for deploying the Claude Enterprise MCP tunnel chart yield a reference deployment only. Adapting it to your organization's security requirements is your responsibility.

The setup offers concrete places to do that work. Render the chart to `rendered.yaml` with `helm template`, review it, and check that each `image` has a digest that you verified. List the narrowest IPv4 ranges that cover your servers under `upstream` in `allowed_ips`. Confirm that the cluster's network plugin enforces the chart's NetworkPolicy, because the proxy doesn't authenticate its caller and any process that reaches it can reach your MCP servers.